**If I save a GitHub credential for sessions behind the Agent Proxy, does anything stop Claude from deleting a repo or adding a key with it?**

On github.com's REST API, there is a guard. The self-hosted Agent Proxy for Claude Code (public beta) rejects known requests that would use a saved credential to:

- obtain a token or secret
- delete a repository or an organization
- grant lasting access, which includes adding a key, adding a person, and transferring a repository

The refusal applies to known requests of those kinds, and other github.com requests still go out with the credential. For hosts other than github.com, depend on the rules you write and on the permissions of the token itself to restrict what the credential can do.